**Q: Claude Fable 5.1 is listed as supporting structured outputs, so I can set `strict: true` on my tools whichever organization the API key belongs to, correct?**

Not in every organization. Claude Fable 5, 5.1 and 5.2 and Claude Mythos 5, 5.1 and 5.2 do support structured outputs, meaning strict tool use (`strict: true`) and JSON outputs (`output_config.format`). The exception is a CMEK organization: there, both features are unavailable for Claude Fable and Claude Mythos models.

If your key belongs to a CMEK organization and you call one of those models, leave `strict` off the tool definitions and leave `output_config.format` out of the request. Your own code then has to validate what comes back before using it.